**Q: Risk detection is on our roadmap for self-hosted Claude Managed Agents. Does that matter yet, or can I choose any inference provider now?**

It matters now. If you plan to use risk detection, check your provider against the risk detection availability details before settling on one. The inference provider is the backend that answers your server's model calls, set through `inference.provider` as `anthropic`, `bedrock`, `vertex`, `foundry`, or `gateway`, and some features depend on which one you pick.

Do the check up front and repeat it ahead of any provider switch, since in self-hosted Claude Managed Agents a missing feature doesn't always cause an error.